A bike-share operator's dispatch assistant has three jobs: count the free docks at a station, edit a rebalancing schedule file, and look online for street closures. Before estimating the work, the developer wants to know which jobs need execution code written in-house.

Tool use on Claude Platform comes in three approaches, separated by who executes the tool. Dock counts belong in a user-defined client tool, where the developer writes the schema and runs the code. File edits fit `text_editor`, an Anthropic-schema client tool: Anthropic publishes the schema, but the developer's application still performs each edit. Street closures fit `web_search`, a server-executed tool that Anthropic runs.

The estimate therefore needs execution code for two jobs. For both client tools, the application receives a `tool_use` block, does the work and returns a `tool_result` block. For `web_search`, it enables the tool in the request and reads the results.